No recovery path exists at Anthropic for Claude data whose protecting key has been deleted from AWS KMS. Moving to a fresh key beforehand isn't an option either, since a key attached to a Claude Platform workspace, or added to a Claude Enterprise organization, stays in place and can't be swapped or taken off. These limits belong to customer-managed encryption keys (CMEK), the feature in which you create the key in AWS KMS and give Anthropic access to it.